Marisol maintains an internal tool that shows her finance team which edition of their report-building skill is in use. Her workaround is a spreadsheet where she copies each edition's name and description by hand, and it drifts out of date.

The Claude API can supply those details directly. Its beta Skills API has a Get Skill Version endpoint that retrieves one specific version of a skill:

```
GET /v1/skills/{skill_id}/versions/{version}
```

The path takes two values. `skill_id` is the unique identifier of the skill, and `version` identifies which version of that skill to fetch. Marisol's tool makes one GET request for the version it needs to show and receives a `BetaSkillVersion` object, whose example response includes `name`, `description` and `created_at`. She can display those values and retire the spreadsheet.